An IT analyst keeps an inventory of every integration that his company connects to Claude. For the legal team's entry he needs the total number of tools and the names of those that deal with requests, tasks and people.

The integration is the connector for Chamelio, a platform for in-house legal teams, and it has 17 tools in total. Its workflow, task and user tools include:

- Workflows: `list_workflows`, `get_workflow_schema`, `initiate_workflow`
- Tasks: `list_tasks`, `get_task`
- Users: `list_users`, `get_current_user`

The other ten tools cover documents, search and the Chamelio agent. In his notes he can add that the connector lets Claude see which tasks are in progress, what step each is waiting on and who is involved, and start a new workflow run, such as an NDA request, after confirming the values with the user.